**Cancelling an MCP push event stream**

How a client stops receiving pushed MCP events depends on the transport. Over stdio no connection exists to close: the request went in through stdin and notifications come out on stdout, so the client sends `notifications/cancelled` naming the original request's `id`. Over Streamable HTTP, where a POST returned an SSE response stream, aborting is enough without any message, by TCP close for HTTP/1.1 or `RST_STREAM` for HTTP/2. Both rules apply to `events/stream` in SEP-3415, the MCP Events extension (Final, created 2026-10-05).